**I'm new to this. Is linking a cloud account to Anthropic for user profiles just bookkeeping, or can it change anything?**

It can change real access, and you can't reverse it yourself. Platforms link an AWS account or Google Cloud project so Anthropic can match the user profile IDs (one per end customer) on Amazon Bedrock or Claude Models on Google Cloud (Google managed) requests. Two side effects matter. First, linking can end access Anthropic already gave the account or project, such as a data retention exemption. Second, on Claude Models on Google Cloud (Google managed), it can give zero data retention (ZDR) to every end customer in the project once your company accepts ZDR terms. If the account or project already has access of its own, ask your Anthropic account team before linking.